**Detailed tool explanations**

More information about what a tool is and how to use it leads to better model performance, according to Anthropic's reference for the Claude beta Messages API. For that reason the reference says "Tool descriptions should be as detailed as possible." Plain-language text can also underline important parts of the JSON schema that defines the tool's input. On a custom tool, the `BetaTool` object, this text goes in the optional string field `description`.